**A place for sample programs that the generator leaves alone**

A developer advocate has written a short sample program showing how to send a first message to Claude from C#, and he would like to contribute it to the official client's repository. He has heard that much of that repository is machine-written and worries that his sample could be rewritten later.

Most of the Anthropic SDK for C# is indeed generated code, and manual patches to it may lead to merge conflicts with changes from the generator, the tool that produces that code. One directory is exempt. According to CONTRIBUTING.md in the GitHub repository anthropics/anthropic-sdk-csharp, "The generator will never modify the contents of the `examples/` directory." If the advocate puts his sample under `examples/`, the generator will not touch it.